**Reproducibility over time**

Reproducibility over time is a harness requirement for evals of Claude API applications. It has three parts: dependencies are pinned, the case set and the grader are versioned together, and the environment is specified. The grader is the function that turns an output into a score, such as an exact match, a unit test or an LLM judge. Scores from before and after a change to it are not comparable.